# Code Review: Scope Challenges in an MCP Server

**Change under review:** insufficient-scope handling for a Model Context Protocol (MCP) server over HTTP, checked against the 2026-07-28 authorization specification. A scope challenge is the 403 response that tells a client which scopes it lacks. One tool needs two scopes, and the server currently behaves as follows.

First attempt:

```http
HTTP/1.1 403 Forbidden
WWW-Authenticate: Bearer error="insufficient_scope", scope="required_scope1 offline_access"
```

Retry after the client re-authorizes:

```http
HTTP/1.1 403 Forbidden
WWW-Authenticate: Bearer error="insufficient_scope", scope="required_scope2"
```

**Comment 1: send both scopes together.** Servers SHOULD put every scope the current operation requires into one challenge. Revealing one missing scope per retry costs several authorization round-trips for a single operation and degrades the user experience. Computing the scopes from the request's arguments and context is fine, provided the result is emitted at once.

**Comment 2: remove `offline_access`.** Refresh tokens are not a resource requirement, so an MCP server SHOULD NOT list `offline_access` in the `WWW-Authenticate` scope. The same holds for `scopes_supported` in its Protected Resource Metadata, so please check that document as well.

**Comment 3: earlier grants need not be echoed.** The `scope` parameter SHOULD describe what this operation needs. The server is not required to repeat scopes the client was granted before, because accumulating scopes across operations is the client's job in the Step-Up Authorization Flow.

**Comment 4: apply one strategy everywhere.** Servers SHOULD be consistent in how they include scopes so clients see predictable behavior, and SHOULD weigh the effect on users, since misconfigured scopes may demand frequent user interaction.

Suggested response, with `resource_metadata` added:

```http
HTTP/1.1 403 Forbidden
WWW-Authenticate: Bearer error="insufficient_scope",
                         scope="required_scope1 required_scope2",
                         resource_metadata="https://mcp.example.com/.well-known/oauth-protected-resource"
```